Diego wants to commit his server configuration so that new teammates start with the same list. One remote server authenticates with an API key that he added as a request header, and he wonders whether anything sensitive will land in the repository.

The MCP Inspector (v2) mostly makes this safe. It keeps credentials out of `mcp.json`, `client.json` and `oauth.json` and stores them separately as secrets, so sharing, committing or syncing those three files does not leak them.

His API key falls under the exception. The Inspector does not treat `headers` as secrets, and it saves them in `mcp.json` exactly as written. A header that carries a credential, whether an API key or a static `Authorization` value, stays in the file. Committing `mcp.json` as it stands would put Diego's key in the repository, so he needs to check the `headers` entries before he shares it.